**`prependPlugins`, `appendPlugins` and mod order in Claude Code**

`prependPlugins` and `appendPlugins` are Claude Code settings in which an organization lists mods, and they affect where those mods sit in the chain of hooks on an event. Claude Code orders the chain by each mod's origin:

1. The built-in guard `sec-default@builtin` (when it loads), mods in `prependPlugins`, and then any other mod that counts as the organization's and isn't in `appendPlugins`
2. Mods you install
3. Mods in `appendPlugins`
4. Other mods built into Claude Code

An earlier mod sees an event before the later ones do.